**An advisor is basically one more helper, so in Claude Managed Agents I add `{"type": "advisor"}` to `subagents.predefined_agents` next to my workers, yes?**

Not on the `multiagent_20261001` type, where such an entry never goes in the roster. The advisor, a model the agent consults mid-turn, is configured only through the block's own `advisor` member, a sibling of `subagents` and `workflows`. In Python:

```python
multiagent={
    "type": "multiagent_20261001",
    "subagents": {"type": "enabled", "predefined_agents": [...]},
    "workflows": {"type": "enabled"},
    "advisor": {"type": "enabled", "model": ...},
}
```

Replace `...` after `"model"` with your advisor model. If you omit `advisor` when creating the agent, it is disabled, unlike `subagents` and `workflows`, which default to enabled. Managed Agents is in beta, and advisor models aren't available on Amazon Bedrock.